Someone who needs a lawyer to review a closing certification and has none is pointed to a referral service run through the professional regulator. In England & Wales that means the SRA or Bar Standards Board; in Scotland, Northern Ireland, Ireland, Canada and Australia, the Law Society; in the US, the state bar; elsewhere, the local equivalent. Non-lawyer users of Anthropic's claude-for-legal corporate-legal plugin see this guidance in the consequential-action gate of the closing-checklist skill.